**Active management and the role of Claude: the case of T. Rowe Price**

An active manager such as T. Rowe Price bases its investment decisions on its own fundamental research. That research has two stages. First, analysts and portfolio managers read and evaluate a large volume of information. Second, they exercise judgment to reach a view. When T. Rowe Price brought Claude further into its investment organization, an expansion announced with Anthropic on September 10, 2026, its goal was to give these professionals more capacity for this type of work.

The research use of Claude Cowork, one of the Anthropic products in the deployment, shows how the two stages connect. Investment professionals ask Cowork to synthesize complex information. With the synthesis handled that way, they have more time left for analysis and debate.

The firm's own leadership described the change as continuous with existing practice. Eric Veiel, who holds the titles of President, Co-head of Global Investments, and Chief Investment Officer, called Claude an extension of a research process that has served T. Rowe Price clients for nearly 90 years. "Claude lets our investment professionals cover more ground and go deeper on what matters," he said.

Judgment also figures in the conditions placed on each application of Claude at the firm. Every application is owned by the business and governed by T. Rowe Price's standards for responsible use. Each is built so that human judgment and accountability stay at the center of client outcomes.